**Q: After changing @Claude's configuration, I should check it from a new Slack thread rather than the one I was already in, correct?**

Correct, that matches what the config-guide skill in the claude-tag-troubleshoot plugin says. Once Claude has explained @Claude configuration, it can suggest that the user run the `debug-plugins` skill in a new Slack thread, and the skill puts the word "new" in bold. The purpose is to confirm that the change actually took effect inside the container.

`debug-plugins` is the plugin's other skill, an in-container diagnostic that determines which configured plugins and skills loaded, which failed and why. The plugin's command for running it against the current session is:

```
/claude-tag-troubleshoot:debug-plugins
```

The short form is `/debug-plugins`.